Which server does an Anthropic CLI (`ant`) command talk to, and can one invocation change it? The API host can be overridden directly on the command line, with no environment variable such as `ANTHROPIC_BASE_URL` involved. The global flag for this is `--base-url`, followed by the URL to call:

```sh
ant messages create --base-url https://api.anthropic.com \
  --model claude-opus-5-6 --max-tokens 1024 --message '{role: user, content: "Hello"}'
```